**Why `rm -rf <dir>/*` is flagged and `rm -rf <dir>` is not**

In Claude Code, two similar commands can be treated differently when `<dir>` is one of your additional working directories or a parent of one. Emptying it with a glob, as in `rm -rf <dir>/*`, is recognized as a removal of a critical path, one of the directories Claude Code guards from `rm` and `rmdir`. Naming the directory directly, as in `rm -rf <dir>`, doesn't set off that check. The glob-only condition is how the critical-path rule covers additional working directories.